# Decision guide: which Claude Code action is behind this key?

One key runs different actions in different parts of Claude Code, because each keybinding context (the area where a block of bindings applies) has its own defaults. Find what has focus, then bind that context's action in `~/.claude/keybindings.json`.

**Left and Right.** In `ModelPicker` they run `modelPicker:decreaseEffort` and `modelPicker:increaseEffort`, changing the effort level. In `AbovePrompt`, where the band that mods draw above the prompt or one of its buttons has focus, Left runs `abovePrompt:previous` and Right runs `abovePrompt:next`, the actions that Shift+Tab and Tab also trigger.

**Space.** In the plugin dialog's `Plugin` context it is `plugin:toggle`, which toggles plugin selection. In `AbovePrompt` it is a second key for `abovePrompt:press`.

**Enter and Escape.** Generic lists (`Select`) map them to `select:accept` and `select:cancel`. In the band, Enter is `abovePrompt:press`, which presses a button, submits an input field or picks a select's highlighted option, and Escape is `abovePrompt:leave`, which hands focus back to the prompt.

**Up and Down.** A generic list uses `select:previous` and `select:next`, also on Ctrl+P and Ctrl+N. A focused select in the band uses `abovePrompt:highlightPrevious` and `abovePrompt:highlightNext`.

**PageUp, PageDown, Home and End.** In `Select` these are `select:pageUp`, `select:pageDown`, `select:first` and `select:last`.

**Letters.**

| Key | Context | Action | Result |
| :- | :- | :- | :- |
| J | `Select` | `select:next` | Next option |
| K | `Select` | `select:previous` | Previous option |
| s | `ModelPicker` | `modelPicker:thisSessionOnly` | Highlighted model applies to this session only |
| I | `Plugin` | `plugin:install` | Selected plugins are installed |
| F | `Plugin` | `plugin:favorite` | Selected plugin sorts near the top of the Installed tab |